**If Claude Code refuses the sound part of my theme, it still applies the rest, right?**

No. A refused `$.theme.set` call sets nothing, and Claude Code versions before v2.1.329 reject any call that includes `sound`. A mod that adds sound should catch the error, log it, and set the theme again without sound:

```javascript
const look = { overrideColorScheme: 'dark' }

export function register(on) {
  on('session.start', async ($, e, next) => {
    try {
      await $.theme.set({ ...look, sound })
    } catch (error) {
      $.ui.log(error.message)
      await $.theme.set(look)
    }
    return next(e)
  })
}
```

`look` is the rest of the theme, which here sets dark mode, and `sound` is your object of `ambience` and `cues`. `$.ui.log` writes the error to the transcript. Theme sound itself plays only in the Desktop app's Code tab.